**Pre-launch checklist for a Claude citations integration**

Run through these items before releasing a feature built on citations, the Claude API capability that returns supporting passages from supplied documents.

- [ ] **Platform confirmed.** Citations are stable on the Claude API, Microsoft Foundry, Claude Platform on AWS, Amazon Bedrock, Amazon Bedrock (bedrock-runtime), and Claude Models on Google Cloud, whether Anthropic managed or Google managed.
- [ ] **Model confirmed.** All active Claude models support the feature, so any active model passes this check.
- [ ] **Data retention status noted.** Citations are eligible for zero data retention (ZDR), with restrictions that apply to Covered Models.
- [ ] **Flow understood.** You provide documents with citations enabled, the API processes them by chunking them into citable units, and Claude responds with citations.
- [ ] **Smoke test passes.** This Python SDK call sends a plain text document block and then a question:

```python
import anthropic

client = anthropic.Anthropic()

document = {
    "type": "document",
    "source": {
        "type": "text",
        "media_type": "text/plain",
        "data": "The grass is green. The sky is blue.",
    },
    "title": "My Document",
    "context": "This is a trustworthy document.",
    "citations": {"enabled": True},
}
question = {"type": "text", "text": "What color is the grass and sky?"}

response = client.messages.create(
    model="claude-opus-5-6",
    max_tokens=1024,
    messages=[{"role": "user", "content": [document, question]}],
)
print(response)
```

In this Messages API request, `"citations": {"enabled": True}` is the part that turns the feature on, and it sits inside the document block. The two sentences in `data` are the citable material. The optional `title` and `context` fields reach the model but are not used as cited content.